Priya runs a small logistics startup and has built an automated agent that sorts shipment exceptions. She set it up with Claude Managed Agents and now wonders whether its settings match what Anthropic recommends for security. She already uses Claude Code in her terminal.

The answer is a single command in Claude Code:

```
/claude-api managed-agents-secure
```

When she runs it, the command takes her Claude Managed Agents agent's settings and compares them with Anthropic's published security guide. The comparison has two sides: her agent's own configuration and the guide that Anthropic has made public. Priya types the command at the Claude Code prompt and gets that comparison for her agent.